ListResources, GetResource, UpdateResource and DeleteResource manage the resources attached to a Claude Managed Agents (beta) session. ListResources lists what is attached. The other three share a per-resource path and differ by HTTP method: GetResource retrieves one resource, UpdateResource updates it, and DeleteResource removes it from the session.

```
GET    /v1/sessions/{session_id}/resources                # ListResources
GET    /v1/sessions/{session_id}/resources/{resource_id}  # GetResource
POST   /v1/sessions/{session_id}/resources/{resource_id}  # UpdateResource
DELETE /v1/sessions/{session_id}/resources/{resource_id}  # DeleteResource
```